**Credentials and workspace for a token count on Claude Platform on AWS**

An AWS key pair, a session token and a workspace ID all appear in a curl request that counts Claude tokens on Claude Platform on AWS. The key pair feeds an AWS SigV4 signature whose service name is `aws-external-anthropic`. The session token and the workspace ID each ride in a header, named `x-amz-security-token` and `anthropic-workspace-id`. These are the four curl arguments for the beta count_tokens endpoint at `https://aws-external-anthropic.$AWS_REGION.api.aws/v1/messages/count_tokens`:

```bash
--aws-sigv4 "aws:amz:$AWS_REGION:aws-external-anthropic" \
--user "$AWS_ACCESS_KEY_ID:$AWS_SECRET_ACCESS_KEY" \
-H "x-amz-security-token: $AWS_SESSION_TOKEN" \
-H "anthropic-workspace-id: $ANTHROPIC_AWS_WORKSPACE_ID"
```